Before anyone on his team adds a new tool, Kwame, the operations lead at a furniture retailer, asks one question: who built it, and has anyone confirmed that they are who they claim to be? A colleague has just proposed an add-on for running the company's social ads from Claude.

The proposal is Facebook Ads by Markifact, and its entry in the Claude marketplace answers Kwame's question in two fields. The "Made by" field names Markifact. The "Developer tier" field reads Verified. The marketplace explains the label this way: "Verified plugins come from developers whose identity Anthropic has verified." So the Verified tier tells Kwame that Anthropic has verified the identity of the developer behind the plugin. A "Learn more" link appears with that explanation on the listing.